**Late, skipped or paused? Telling three outcomes apart**

An expected session that fails to appear on time can mean different things in self-hosted Claude Managed Agents. A scheduled deployment, which starts an agent session at set times, may be delayed, may lose a run, or may be halted until someone repairs it.

**Late.** The cause is load. When every server is busy, the run yields to people's messages for a maximum of 30 minutes and then goes ahead. Several due times that pass during the wait produce one run. A single delay resolves itself. A pattern of delays is the signal to add a server or increase `scheduler.max_concurrent_turns`.

**Skipped.** An outage of all servers produces this. On recovery, the server starts just the latest missed run, provided that it is less than an hour overdue, and earlier missed runs never start. The server's log records skips, and searching it for `skipped a deployment's scheduled runs` finds them.

**Paused.** Here a dependency is broken. If something the schedule uses, a vault for instance, has been archived or is missing, the server refuses the run and pauses the schedule. Waiting doesn't help. Authenticate with the server API key, list the runs that have errors, and let each error guide the fix. Unpausing afterward belongs to the deployment's creator, because an administrator's rights over other people's deployments cover reading, pausing and archiving.

| Outcome | Trigger | Response |
| --- | --- | --- |
| Late | All servers busy | Add capacity if frequent |
| Skipped | All servers down | Search the log |
| Paused | Archived or missing dependency | List errors, fix, unpause |